**I'd like my Claude Managed Agents agent to work on code in a GitHub repo. How does the repo get into the session with the Ruby SDK?**

Mount it as a session resource. Add an entry of type `"github_repository"` to the `resources:` array when calling the beta method `client.beta.sessions.create`. The entry gives the repository `url`, the `mount_path` where it is mounted, and a GitHub token in `authorization_token`.

```ruby
session = client.beta.sessions.create(
  agent: agent.id,
  environment_id: environment.id,
  async_tools: {type: "enabled"},
  vault_ids: [vault.id],
  resources: [
    {
      type: "github_repository",
      url: "https://github.com/org/repo",
      mount_path: "/workspace/repo",
      authorization_token: "ghp_your_github_token"
    }
  ]
)
```

The `agent` and `environment` here were created earlier, as was `vault`, a credential store holding the GitHub MCP server credential. The repository is specified on the session, and this one is mounted at `/workspace/repo`.